**400 for your organization's configuration**

A 400 for your organization's configuration is one of two MCP tunnel setup errors in Claude Enterprise whose fix is to contact your Anthropic account team. The other is a 403 that carries the message `Tunnel management API is not enabled`. Both appear in the setup component's log, so read the message along with the status: other 400 and 403 responses have their own fixes.